**Q: We've run our messaging through another vendor for years, and I'm curious about Sent. Can its Claude plugin help us switch over, and is it any use for the engineering side once we've moved?**

The Claude marketplace listing for the Sent plugin says that it can be used to migrate to Sent from other messaging providers, so a switch like yours is among the stated uses. For engineering and operations work, the listing names two more tasks: building webhooks and analyzing the deliverability of messages. Its wording is "build webhooks, analyze deliverability, and migrate from other messaging providers." Those three tasks sit alongside the plugin's main purpose, which the listing gives as sending and managing SMS, WhatsApp, and RCS messages with Sent. The page is at claude.com/marketplace/plugins/sent.